**`effortSlider:thisSessionOnly`**

`effortSlider:thisSessionOnly` is a Claude Code keybinding action in the `EffortSlider` context, which is the slider you get by running `/effort` with no arguments. It applies the focused effort level to this session only. The default key is s, and you can choose another in an `EffortSlider` block of `~/.claude/keybindings.json`. The action requires Claude Code v2.1.257 or later.